**`503` on a Linked billing refresh has two meanings**

`503` from `auth.claude.com` during a customer token refresh (Linked billing, Claude Platform OAuth beta) is either a refusal or an ordinary server error. It is a refusal only when the response has a `retry-after` header and also `"type": "error"` at the top level of the body. A refusal revoked nothing: wait at least as long as `retry-after` says, then resend the refresh token. If either mark is missing, handle the response like any other `5xx`, where the refresh might have worked.